**Q: Does "one change per round" mean I can edit only one file or one line when tuning a Claude app on an eval?**

No. The unit is one idea: a single hypothesis about why cases fail, and its patch may touch several places. What you avoid is bundling unrelated edits, because a gain won't reveal which part did the work and a drop won't reveal which part to revert. Going tiny fails too. If a change's best-case gain sits inside the noise floor, the range where a score difference can't be told from noise, it gets kept or reverted largely by chance. A string of such changes spends full eval passes and teaches you nothing.